A client can compute every inclusion or consistency proof for the Access Transparency transparency log (beta) on its own, from the Merkle hash tiles that the Compliance API serves. Calling `GET /inclusion` or `GET /consistency` is a convenience, and trust in those endpoints is never required, since the client validates whatever hashes come back against a signed checkpoint. The tiles, along with checkpoints and entry bundles, use one exact wire format: C2SP tlog-tiles.